The "Analyze Photo with Claude" control is a feature of Claude for iOS that quickly sends images to Claude for analysis. It can be added in two places: Control Center and the Lock Screen. Once it is on the Lock Screen, the user can access it without unlocking the device or opening the Claude app first. The control is available on iOS 18 and above.